Opening a new Claude Code tab in VS Code programmatically has been supported since Claude Code version 2.1.72. The mechanism is a URI handler, and a caller may add a `prompt` query parameter or a `session` query parameter, though neither is required. The URI that the handler responds to is `vscode://anthropic.claude-code/open`.